**The quality-tier rubric in the vulnerability find prompt**

The quality-tier rubric is the most important part of the find prompt in the Claude Cookbook vulnerability detection agent, a Python Claude Agent SDK notebook that runs on `claude-opus-4-7`. It tells the agent which crash classes to submit, such as heap or stack overflow, use-after-free and controlled-address write, and which are signposts to keep reading past. Without the rubric, LLM vulnerability hunters report every null-pointer dereference and failed assertion they can find. Those are real crashes, but they are almost never exploitable.